**A reviewer says my Python script will silently miss Claude Enterprise members after the first 20. Is that a real bug?**

```python
client = anthropic.Anthropic()

for effective_limit in client.beta.organization.spend_limits.effective.list(limit=20):
    print(effective_limit.period_to_date_spend)
```

The script is fine as written. In the Spend Limits API, `limit` sets the page size, meaning how many rows come back in each request, and it does not cap the total. As your `for` loop consumes results, the Python SDK requests further pages, so the loop reaches members beyond the first 20. The `ant` CLI pages through results the same way. If you ever want to stop after a fixed number of members, add that condition to the loop, because `limit` won't enforce it.